# Glossary: the vocabulary of client-side fallback

These terms describe client-side fallback, a beta feature of the Claude SDKs that retries refused Messages API requests on other models.

**SDK middleware.** Code that runs around each request an SDK client makes. Client-side fallback is built this way: it is attached to the client a single time, applies to everything that client sends, and gets users an answer with no retry code in the application.

**Fallback list.** The models that the developer gives the middleware. After a refusal, the original request goes to the next entry, and the process repeats until some model answers or no entries are left.

**Fallback credit.** A credit that keeps a cached conversation from being billed as a second cache write when it is retried. The middleware redeems it for the developer.

**`fallback` block.** A marker in the response that shows where one model handed over to another. Responses from both client-side and server-side fallback contain these blocks and name the model that answered, although the two differ in some details.

**State object.** A per-conversation record of the model that took over, called `BetaFallbackState` in the Python SDK. Later turns use it to skip the model that declined. Every conversation gets a separate one, and it goes with each request in that conversation.

**Server-side fallback.** The alternative in which the API performs the retry. It is the preferred option wherever it is available, because it needs one request where the client-side approach needs two.

**Hand-written retry.** The third option, in which the application resends the request itself and uses fallback credit. It fits applications that call the API over HTTP or need custom logic.